`anthropic.NewClient` has a preferred form and a special-case form in the Claude API Go SDK. Called with nothing, it takes credentials from the environment, and that is the form to favor for local development, where a key should not be hardcoded. Called with `option.WithAPIKey`, it uses an explicit key, which is appropriate only when a specific key must be injected.

```go
// Preferred for local development
client := anthropic.NewClient()
```

```go
// Only when a specific key must be injected
client := anthropic.NewClient(option.WithAPIKey("your-api-key"))
```